# Design note: splitting competitor research between the Claude apps and Claude in Chrome

**Context.** A marketing team on paid Claude plans wants a one-off market report and a recurring check on a few known competitors. The team uses the classic side panel of Claude in Chrome, the extension that lets Claude work in the Chrome browser.

**Decision 1: the market report goes to the Claude apps.** The team does not yet know where the useful material is and needs Claude to discover sources. The report will then pull from dozens of articles. Exploratory research and complex synthesis across many sources are both better served by the Claude apps than by the extension.

**Decision 2: the recurring check goes to Claude in Chrome.** Here the sites are known and the task is specific, targeted and repeatable, which is the extension's territory. The starting prompt:

```text
Visit [competitor website]. Check: latest blog posts, pricing page updates, careers section for new roles. Note anything new or changed. Summarize in a brief.
```

**Decision 3: how the check is saved.** The classic side panel offers two routes that start from a chat. If the prompt works as sent, the analyst hovers over it and saves it as a shortcut with the icon that is revealed. If completing the workflow took several chats, the analyst clicks "Convert to task" in the conversation header to store it as a repeatable shortcut.

**Operating note.** The analyst does not have to watch the run. Claude carries on when the analyst moves to a different tab, on the condition that Chrome stays open. Notifications are turned on so that Claude signals a permission request or a completed brief.